**Q: My parser crashed reading the email from a List User Activity row because `user` was null. Is that a bug?**

That is expected behavior. In responses from List User Activity (`GET /v1/organizations/analytics/users`, a beta Claude API endpoint for Claude Enterprise organizations that needs a key with the `read:analytics` scope), `user` identifies the person a row describes. It is null on rows aggregated across users, such as those you get with `group_by[]=rbac_group_id`, which rolls members up per RBAC group.

On per-user rows, `user` is an object with three fields. The `type` field is always `"user"`, `id` is a tagged identifier such as `user_...`, and `email_address` is the user's email address. Have your parser check for null before it reads `user.email_address` or `user.id`.